The Claude Enterprise Analytics API's usage and cost endpoints, in public beta as of May 7, 2026, take two setup steps, and both belong to the organization's Primary Owner. The Primary Owner turns on access at claude.ai/admin-settings/api-access and creates a key with the `read:analytics` scope. These are the endpoints that return token usage and USD cost.